Six volunteers at a robotics manufacturer are piloting new Claude workflows, and their lead wants a page totaling their activity, chats and sessions. The developer has their email addresses but no idea what to pass to each query.

The link is the `user_...` ID. The Compliance API's List organization users endpoint returns each member's `id` beside `email`, for example `user_01WxYzAbCdEfGhJkMnPqRsTu`. The same IDs work elsewhere, under two filter names:

| List | How to narrow by user |
| --- | --- |
| Activity Feed | `actor_ids[]` |
| Chats and messages | `user_ids[]` |
| Remote session list | `user_ids[]` |
| Local session list | No user filter |

For local sessions, the developer reads the list and attributes each session by the `user.id` on the session object, keeping those that match the six IDs. The initial user lookup requires a Compliance Access Key with `read:compliance_user_data`.